A craft brewery group's workflow tool has one credential box, and it cannot take a token. The developer needs it to promote site managers to admin in the Claude Console organization.

Through the Admin API, an API key can invite, promote, change or remove admins only after an admin turns on **Allow API keys to perform sensitive actions** on the Console's Security page. A personal key or service account key has a second condition: the account linked to it must itself be an admin.

The setting carries a real cost. Anyone who finds a leaked key can perform sensitive actions as well. With a Console Admin API key, for instance, they could invite themselves as an admin, and deleting the key would not remove them. Anthropic turned the setting on in some organizations to keep existing scripts working, so the developer checks its state first. It should go off once nothing needs it.